Instructions, a list of valid categories, several worked examples and one visitor's email: a developer at a science museum has all four pieces ready and is sketching a helper that spreads them over a made-up back-and-forth conversation before sending them to Claude.

Anthropic's ticket routing example for the Claude API needs no such helper. It builds one string, `classification_prompt`, inserts the ticket text between `<request>` tags, and passes the whole string as the `content` of a single message whose role is `user`. In the Python SDK the `messages` list for each ticket therefore has exactly one entry. The prompt below is shortened, and the full version also carries the valid intents and the examples.

```python
classification_prompt = f"""You will be acting as a customer support ticket classification system.
<request>{ticket_contents}</request>
Return only the summary and the intent.
"""

message = client.messages.create(
    model="claude-haiku-5-5",
    max_tokens=2048,
    output_config={"effort": "low"},
    messages=[{"role": "user", "content": classification_prompt}],
)
```